**Q: A Claude Tag API response gave me `slack_channel_id` starting with `slch_`. That doesn't match anything in Slack. Where's the real channel ID?**

Look at `slack.channel_id`. In the Claude Tag API (beta, Claude Enterprise organizations only), Slack's own IDs in a request body or response are always under `slack`: `slack.channel_id` and `slack.workspace_id`.

The names `slack_channel_id` and `slack_workspace_id` each have two meanings, depending on where they appear:

- **Request body or response:** the `id` that the Claude Tag API issues, starting with `slch_` for a channel and `slws_` for a workspace.
- **Query parameter:** Slack's own ID.

The `slch_` value is therefore correct for a response, and it's what a request body's `slack_channel_id` expects.